Customer-managed encryption keys (CMEK) have limitations, and enabling them disables or changes some things in Claude. The "Customer-managed encryption keys" page in the Claude API Docs gives the complete details: what is encrypted, what is disabled or changed, and what the limitations are. It also holds setup guides for each cloud provider, covering AWS KMS, Google Cloud KMS, and Azure Key Vault. CMEK is optional and open to eligible organizations on Enterprise plans and the Claude Platform.